**Q: I've got a selfie of my presenter and three shots of a shoe. My understanding is that the QuickDesign skill wants the person passed once and the shoe from all three angles. Is that right?**

Yes. The pre-generation checklist in the QuickDesign skill's multi-reference pattern guide allots one reference image for subject identity. For a product or prop it allots as many angles as the user provided, typically 1 to 3. Your case comes to four references, each passed with its own `--reference-image` flag and numbered in submission order, so the selfie passed first becomes `@Image1` and the shoe photos become `@Image2` through `@Image4`. The guide also warns against passing the avatar twice, saying that this confuses the model rather than strengthening identity.